**Best way to have my agent post build results to Slack without exposing a secret?**

*We already have an incoming webhook for the channel. My plan was to store its URL as a vault environment variable in Claude Managed Agents and let the agent POST to it.*

The webhook won't work through a vault. A vaulted environment variable appears in the sandbox as a placeholder, and Anthropic swaps in the real value only in request headers and bodies. An incoming-webhook URL carries its secret in the URL path, where substitution never happens.

Switch to header-based auth instead: have the agent call Slack's `chat.postMessage` with a bot token in the `Authorization` header. The same fix applies to any endpoint whose secret is part of the path.